An astronomy club's observing assistant begins with three saved sky guides in the first user message. Later, a custom lookup tool returns two telescope articles. The volunteer who built it keeps a separate list per message, and a citation arrives pointing at position 4, which none of his lists contain.

The guides and articles are `search_result` blocks, the Messages API content type that lets `claude-opus-5-6` cite material you supply when citations are enabled. A citation's `search_result_index` begins at 0 and counts every `search_result` block in the whole request, in order of appearance. The count continues across messages and tool results and does not reset in each one.

Here the sky guides are 0, 1 and 2, and the telescope articles are 3 and 4. The repair is one flat list, built by walking the request's messages from first to last and appending each `search_result` block as it appears.